**Code review: a Python summarization pipeline moving to batches**

The change under review summarizes many questions against one long shared report. It uses prompt caching, which lets the Claude API reuse a prompt prefix, and it plans to move the bulk of the work to the Message Batches API.

**Comment 1: outdated call path.** The helper contains this line:

```python
client.beta.prompt_caching.messages.create(**params)
```

This looks copied from an old example. It is the typical trigger for `AttributeError: 'Beta' object has no attribute 'prompt_caching'` in the Python SDK, which also tends to appear after upgrading. Drop the beta prefix:

```python
client.messages.create(**params)
```

**Comment 2: the cost estimate assumes every batch request hits the cache.** That assumption is unsafe. The Message Batches API supports prompt caching, but its asynchronous requests may run at the same time and in no fixed order. Hits are best-effort.

**Comment 3: reconsider the 5-minute cache.** A batch request often takes somewhere between 5 minutes and 1 hour to complete. For that reason the 1-hour cache typically does better here and can improve the number of hits.

**Comment 4: split the submission in two.** The plan sends all requests in one batch. The most cost-effective pattern is different. Group the requests that share the report as their prefix, then submit a batch of just one of them with a 1-hour cache block so that the prefix is written to the 1-hour cache. Add monitoring for that job, and send the other requests the moment it completes.